A newly hired security analyst inherits hundreds of storage locations and suspects that somewhere in them a colleague has saved a password in a plain document. She wants to know what kind of company builds tools that actually open files and read them for such problems. Wiz, the subject of an Anthropic customer story about Claude Code, is one. It is a cloud security platform with over 2,000 employees that helps security teams gain visibility into their cloud environments, manage security posture, and take remediation steps across the full development lifecycle. The group responsible for her kind of problem is Wiz's Data Security Posture Management (DSPM) team. That team scans customer files across every environment and reads their contents to identify security issues such as exposed credentials or sensitive data.